An illustrator-turned-designer has an investor meeting on Monday and only slides to show. A friend at a larger company has a different problem: a good concept that everyone stopped discussing long ago.

Anthropic's case study on Figma reports early users of Figma Make in both situations. Figma Make, powered by Claude, creates interactive prototypes or apps from descriptions or existing Figma designs. One designer pitched a VC, a venture capital investor, on a startup idea by prototyping it over a weekend in Figma Make, and impressed the investor with a fully functional demo. Another user brought a long-shelved concept to life with Make, and turning it interactive finally got the company talking about it again. The case study presents both as examples that early users shared of new workflows made possible by faster prototyping.